Staying within one major line of `com.anthropic:anthropic-java` keeps a Java application on the same Claude API version, since requests go out under the version that was current when that major line was released. A team that wants a later API version changes the major number of its Anthropic Java SDK dependency. For API version `2026-10-21`, the earliest SDK release that uses it is 3.0.0.